**Am I right that L'Oréal's use of Claude Code was still a small early test, not a full engineering rollout?**

That matches what the Claude Platform case study on L'Oréal reports. It describes early testing of Claude Code with 30 to 50 developers, and says the testing was showing promising results for engineering productivity. The case study attaches no productivity figure to those results. Claude Code is one of the tools, along with GitHub Copilot, through which L'Oréal uses Claude across its software development lifecycle. That is one of the company's two primary uses of Claude, the other being AI assistants that require high-quality reasoning.